Hana, a graduate student, moves around her terminal by keyboard and often taps keys out of habit. She wants to know where the selection lands if she does that while being asked to wipe something, or while drafting a bug report.

Claude Code 2.1.332 changed both cases. On destructive questions, such as `/clear` from an agent's view, the PgUp and Home keys now go to No. If Hana presses either key on such a question, No becomes the selected answer.

The same release changed `/feedback` drafts in the terminal to open on "Not now". That option sits above separate rows, one to send the report alone and one to send it with the transcript. To submit a report, Hana moves down from "Not now" and picks the row she wants.